# Decision guide: lowering what PR Steward costs

PR Steward, part of Claude Code, pushes fixes to GitHub pull requests and is paid for with usage credits. Pick a control by the question that you're trying to answer.

**Where is the money going?** For one repository, the estimated spend is in its **Edit** dialog on the **Claude Ship** page. For the whole organization, claude.ai/analytics/pr-steward shows an estimated total for the last 30 days.

**Should the limit cover PR Steward as a whole?** Change its monthly limit in **Organization settings > Usage**, under **Services**, in the **PR Steward** row. If the row is missing, PR Steward hasn't been turned on yet, because it appears only after the first time.

**Should the limit cover one repository?** That repository's **Edit** dialog holds both its spend cap and its monthly spend limit.

**Would turning usage credits off end the charges?** No. Billing for PR Steward continues while usage credits are turned off.

**Are reviews of PR Steward's pushes the expense?** By default, every push from PR Steward can start a billed Code Review. The **Skip reviews of Steward's own pushes** switch has Code Review skip them. The trade-off is that a required **Claude Code Review** check still passes, so those commits can merge with no review. Choose this option only after branch rules require an approval after each push. Teams that use Claude Approvals should also check whether their policy allows merges without human review.

**Does the switch remove all of those reviews?** It doesn't. A billed review can still start, for example when PR Steward pushes while a review is queued or running, or pushes on top of another person's commit that Code Review hasn't finished reviewing.